**Q: I'm putting my designs' surface numbers in one table with the Binder Gauntlet reference proteins. Any traps?**

A: One main trap: the Binder Gauntlet back-tests warn that reference structures are not like for like with a design's. The reference structure columns come from experimental structures, which lack disordered loops and termini, with a median 6% of each sequence unresolved. They therefore read slightly more hydrophobic than complete models. A design's columns come from a predicted complex. Whenever the two sit in one table, say which is which. Coverage is also partial, since 18 of the 24 references have a structure and 15 have a partner chain. Antibody Fab chains were cut to the Fv, the variable regions.